A development officer spends the day switching between the donor database, office documents and several tools made for the charity sector, and would like to work with them without hopping from window to window. Claude for Nonprofits connects Claude to tools that an organization already uses. The team can work across Salesforce, its productivity suite, and nonprofit-specific plugins like Blackbaud, Benevity and Candid, all in one place. Those three names are Anthropic's examples of nonprofit-specific plugins. Nonprofit plugins are included in the Claude for Nonprofits Team plan, and the Enterprise plan includes everything in Team, so the development officer has them under either plan.